**Will users notice if I reinstall the sandbox chart in the middle of the day? This is self-hosted Claude Managed Agents on GKE, recovering from a missed `v1beta1` switch.**

They will. No session gets a sandbox until the reinstall is done, so treat it as an outage. Sandboxes, volumes, and network policies survive, while Helm's history is erased.

Start only after `kubectl api-versions | grep agents.x-k8s.io` stops listing `v1alpha1`, and meet the requirements of the `v1beta1` move first:

- A server that already runs the latest release
- That release's archive, with its images pushed
- Helm 3, or Helm 4.1.1 or later
- Cluster administrator rights
- Automated sync, such as Argo CD's, turned off until its source matches your changes

If you can, rehearse on a staging cluster.